The Billing page of the Claude Console, at platform.claude.com/spending/billing, shows where an organization stands on Claude API spending. It displays the organization's available credit balance and its credit usage, on the same page where credits are bought. An organization on monthly invoicing, which is billed in arrears instead of buying credits upfront, can view its charges for the current billing period there.